**`server_name` versus `mcp_server_name`**

`server_name` is the field in which an `mcp_tool_use` block, the record of Claude calling a remote Model Context Protocol tool through the Messages API's beta MCP connector, says which server was called. It appears with `id`, `name` and `input`. Two related objects spell the field differently and use `mcp_server_name`: the `mcp_toolset` that configures a server's tools in the request, and the `mcp_tool_listing` block that records the tools a server returned.

```json
{
  "type": "mcp_tool_use",
  "id": "mcptoolu_014Q35RayjACSWkSj4X2yov1",
  "name": "echo",
  "server_name": "example-mcp",
  "input": { "param1": "value1", "param2": "value2" }
}
```